A retired actuary working on an old probability conjecture sees the planning step of his automated run come back interrupted. He wonders whether the whole attempt is over.

One such failure does not end it. In `/math-proof:siege`, part of the math-proof plugin for Claude Code, the judge is the sub-agent that writes each round's questions, reads the workers' answers and keeps the ledger of claims. The skill tells Claude to relaunch a judge step once, immediately, when it comes back errored or interrupted, and every judge step is a new subagent launch. The limit is two consecutive failures: if the same judge step fails twice in a row, by erroring out or by writing none of its files, Claude is to stop and report where things stand. A single lost worker, by contrast, is recorded and the protocol carries on.